**Q: Every request to the webhook route in the Zoom plugin's example goes through the signature check before anything else happens, doesn't it?**

One event type is handled earlier. The chaining example in the partner-built Zoom plugin, from Anthropic's knowledge-work-plugins repository, answers Zoom's `endpoint.url_validation` event before it reaches the signature check:

```js
if (req.body.event === 'endpoint.url_validation') {
  const plainToken = req.body.payload?.plainToken;
  const encryptedToken = crypto.createHmac('sha256', process.env.ZOOM_WEBHOOK_SECRET).update(plainToken).digest('hex');
  return res.json({ plainToken, encryptedToken });
}

if (!verifySignature(req)) return res.status(401).send('invalid_signature');
```

For that event, the handler reads `payload.plainToken`, computes `encryptedToken` as its HMAC-SHA256 hex digest using `ZOOM_WEBHOOK_SECRET`, and replies with the JSON object `{ plainToken, encryptedToken }`. All other events move on to `verifySignature`, the function that checks the `x-zm-signature` header.